**Q: Which regimes come up for a consumer or retail launch in the product-legal plugin, and does it handle subscriptions that renew automatically?**

Auto-renewal is part of the consumer/retail/marketing overlay, a list of sector regimes in the launch-review skill from Anthropic's claude-for-legal repository. For auto-renewal, it names ROSCA, CA ARL, and NY GBL § 527-a for consumers or GOL § 5-903 for B2B services, with a note to verify which applies. The rest of the overlay lists FTC Act § 5, the Made-in-USA rule, the Green Guides, CAN-SPAM, TCPA (with Shaken/Stir for calls) and state sweepstakes/promotions law.